Earlier rounds of a shopping or merchant conversation, search payloads among them, can be served from cache on the next model call if the newest persisted message carries a breakpoint, meaning a mark that ends a cacheable span. The commerce-agents reference agents add that mark to the final persisted block of the request being sent, and only there. The function responsible is `build_request_messages(messages, rolling_breakpoint=...)`, one of three breakpoint helpers in `commerce_common/prompt_assembly.py` of anthropics/commerce-agents.